A coworking chain's internal tools engineer has drafted a nightly job that would grep the instruction folders that site managers upload to Claude for suspicious code. If the company is a Claude Enterprise organization and scanning is available to it, a built-in setting scans these custom Agent Skills automatically.

To enable it, open claude.ai, go to **Organization settings**, then **Policy settings** (https://claude.ai/admin-settings/plugins/policy), and turn on **Plugin security scanning**. Starting at that point, a Skill gets scanned when a member uploads or edits it in claude.ai or Claude Cowork.

The setting has limits. Uploads through the Claude API's Skills API (`/v1/skills`), including from the Claude Console, go unscanned. So do Skills present before activation. Organizations with certain data handling configurations, such as CMEK, ZDR or HIPAA readiness, are excluded. The scan adds to the manual review checklist and does not stand in for it.